A gating grader, one whose result an eval's decision gates depend on, has two requirements when evaluating a Claude agent. It must read the artifact the agent actually writes. It must also be immune to anything outside the fixture, the controlled setup for the test case: host repo state, pre-seeded files and the wall clock should be unable to flip its result. A grader that escapes its fixture measures the environment, not the agent.